**Before my code asks for a skill's versions, I check that the ID starts with `skill_` and has a fixed number of characters. Is that a safe check?**

No, it could break. In the Claude API's beta List Skill Versions endpoint, `GET /v1/skills/{skill_id}/versions`, the only path parameter is `skill_id`, a string that uniquely identifies the skill. An ID can look like `skill_01JAbcdefghijklmnopqrstuvw`, but the format and the length of skill IDs may change over time. A validator built on a prefix or a character count could therefore reject a valid ID later on. Store the value as a plain string and insert it into the URL unchanged.